**Q: I heard artifacts are BAA-covered on Claude Enterprise, so I take it an artifact stays covered when someone publishes it or makes one in Cowork. Correct?**

That goes further than the coverage does. Artifacts in chat are covered as Eligible Services under versions of Anthropic's Business Associate Agreement (BAA) accepted after December 2, 2025, once a Primary Owner has activated HIPAA compliance and accepted the BAA.

Three kinds of artifact fall outside it:

- Published artifact pages
- Artifacts in Cowork (local mode)
- Artifacts in Claude Code (local mode)

"Local mode" refers to sessions running on a member's own computer. None of these three is covered, even if it is accessible in your organization.